# From 10% to 97%: Measuring Each Step of a Claude Ticket Classifier

The Claude Cookbook guide "Classification with Claude," published May 19, 2024, builds a Python classifier that sorts insurance support tickets into 10 categories. Its notebook calls the Claude API with `MODEL = "claude-haiku-5-5"`. Four approaches were scored in turn against a test set of 68 tickets:

| Approach | Reported accuracy |
|---|---|
| Random baseline | about 10% |
| Simple prompt | about 70% |
| RAG | 94% |
| RAG plus chain-of-thought | 97% |

RAG, or retrieval-augmented generation, here means finding the five labeled training tickets most similar to the new one and placing them in the prompt as few-shot examples. Chain-of-thought means asking Claude to write out its reasoning before it commits to a label.

That last addition cleared up most of the edge cases that had tripped the earlier versions. The guide's explanation was that reasoning explicitly through each decision lets Claude separate ambiguous cases more reliably. In the per-category report for RAG plus chain-of-thought, eight of the ten categories reached 1.00 in both precision and recall. Precision is the share of a category's predictions that were right, and recall is the share of its true tickets that were found. The two exceptions were Billing Disputes, with precision of 0.82, and Billing Inquiries, with recall of 0.67.

The method behind the table is empirical evaluation: each prompt change is followed by a measurement, so intuition does not decide which version wins. Because a number was taken at every stage, the contribution of each technique is visible. Retrieval accounted for the jump from roughly 70% to 94%, and chain-of-thought added the final three points.